On a small PC in a craft brewery, a monitoring program plots fermentation temperatures and writes the picture to disk as `chart.png`. The brewer wants Claude to describe the trend, but the PC hosts nothing on the web, so there is no link to pass along.

With the Claude API C# SDK, a local file travels inside the request as base64, a text encoding of the file's bytes. The program reads the bytes, encodes them, and places the string in a `Base64ImageSource` with its media type:

```csharp
string imageData = Convert.ToBase64String(File.ReadAllBytes("chart.png"));

var content = new List<ContentBlockParam>
{
    new ImageBlockParam { Source = new Base64ImageSource { Data = imageData, MediaType = MediaType.ImagePng } },
    new TextBlockParam { Text = "Did the temperature hold steady?" },
};
```

`MediaType.ImagePng` marks the data as a PNG. The list becomes the `Content` of a `UserMessageParam`, where a bare `[...]` would fail with CS9174.